**Which interface name goes in the ping-blocking rules?**

*Pings between my self-hosted Claude Managed Agents sandbox pods succeed on Kubernetes. I know node firewall rules fix it, but what do I match on, and is one run enough?*

Use these two rules, one for IPv4 and one for IPv6:

```bash
iptables -w -t mangle -I PREROUTING 1 -i veth+ -p icmp --icmp-type echo-request -j DROP
ip6tables -w -t mangle -I PREROUTING 1 -i veth+ -p ipv6-icmp --icmpv6-type echo-request -j DROP
```

`ip link` shows the prefix of the pods' interfaces, and that prefix replaces `veth`. When the interfaces have a `master`, such as `cni0` on k3s, that name replaces all of `veth+` instead.

A single run isn't enough. Run both commands on each sandbox node, and have the node run them at every boot. Then repeat the ping and confirm that it reports `100% packet loss`.